**Can Anthropic keep doing the reviewing?**

A security lead might want the controls of Enterprise Frontier Safeguards (EFS, in beta) on a Claude Platform workspace while leaving review to Anthropic's staff. That pairing is not available. Responsibility for reviewing the Safety Cases that Anthropic sends belongs to your organization in every EFS workspace. The setting behind this is Anthropic Human Review: it is always off with EFS, and the Claude Console switches it off for the workspace when the EFS choice is saved.